How small can an agent definition be in Claude Managed Agents? It needs a label that people can read and an indication of which Claude model to run. A system prompt is not mandatory, and the same goes for tools, MCP server connections, skills, a description, multiagent settings and metadata. The label goes in `name` and the model goes in `model`, the only two fields marked as required on the agent object:

```json
{"name": "Triage bot", "model": "claude-opus-5-5"}
```